Keeping agents from gaining direct access to employee credentials or internal systems is the stated intent behind how JPMorganChase hosts Claude Code. To that end, as Anthropic described on November 9, 2026, the firm runs Claude Code on its own infrastructure inside controlled environments. One of them is the firm's containerized development platform, which is called Devspace.